**A shopping list before the first run**

A co-working space wants Claude to book meeting-room equipment through a vendor site that has no programmatic interface. The developer estimating the work asks what Anthropic's SDK provides and what he must bring.

The browser and computer toolsets, in beta in the Python and TypeScript SDKs, run the checks he configures, send each passing call to a driver and build the `tool_result`. The tool runner can handle the loop. The SDK includes no browser, no desktop, no ready-made driver and no URL policy, so he supplies them.

The driver, which operates the browser or desktop, can come from a partner integration, and with one an agent takes a few lines of code. If none fits, he can implement his own with a library such as Playwright. The claude-quickstarts repository has an example browser driver, which isn't production code.